Amazon Bedrock (bedrock-runtime) and Claude Models on Google Cloud (Google managed) each have their own setup steps for Enterprise Frontier Safeguards (EFS) for customer traffic, the beta feature for offering EFS to customers a company serves with Claude. To start on Bedrock, a company follows the Amazon Bedrock setup steps. To start on the Google managed platform, it follows the Google Cloud setup steps for platforms. Both support EFS through the Messages API.